**Timeline: from setup to incident with claude-tag-oncall**

claude-tag-oncall is the oncall plugin for @Claude in Slack. It assigns certain tasks to calm periods and others to live incidents.

**At setup, in the monitoring channel.** The `oncall-init` skill runs in the team's standing channel for alerts. The connectors that exist in the workspace are recorded in the tools list of the oncall memory, the shared notes that every channel reuses. The plugin has Claude regard this list as an inventory of what exists, not as access it has. Setup is also where a missing connector is raised: if the team keeps needing a tool with no agent connector (an admin-configured credential Claude holds), the README's durable fix is for a workspace admin to add one, requested while nobody is under pressure.

**When setup meets the team's documents.** A runbook doc or repo with standing instructions, for example a CLAUDE.md or a doc on investigation process or report formats, prompts a question about importing them. A team with nothing written is offered a starting policy doc instead, drafted from a bundled template into its own doc store. The draft addresses severity levels in the team's words, incident declaration, deploy windows, escalation preference and cadences, with each default marked "(proposed)" for editing.

**On acceptance.** The accepted policy doc becomes authoritative through that same import.

**When an incident channel opens.** The `incident-init` skill says which data it lacks and how someone present can paste it. The request for an admin to add a connector is never made mid-incident.

**During each investigation.** An imported doc is read first. Its process and format instructions take precedence over the skills' built-in defaults, including report templates, while safety rules are never overridable.